**Postmortem exercise: the half-written file from a streaming Claude tool runner**

**Setting.** In this hypothetical incident, an agent used the beta tool runner of the Claude TypeScript SDK, `client.beta.messages.toolRunner({...})` with `stream: true`, which loops over model turns and executes tool calls. Its file-writing tool was defined with `betaZodTool`, and the installed `@anthropic-ai/sdk` release was older than 0.121.0.

**Event.** A turn hit `max_tokens` while the tool's input was still being generated. The tool ran and saved a file that ended mid-paragraph.

**Why validation passed.** The runner did check the input, because `betaZodTool` input is compared with its Zod schema before `run` is called. A truncated input can still satisfy a schema: the content field was a string, only a shorter one. A `betaTool()` JSON-Schema tool would have offered less protection, since it gets no runtime validation and has to check its input inside `run`.

**Why the tool ran.** Releases before 0.121.0 execute a turn's tools even when its `stop_reason` is something other than `tool_use` or `pause_turn`, and the agent never inspected that field.

**Fix.** The loop now examines every turn:

```typescript
for await (const messageStream of runner) {
  const message = await messageStream.finalMessage();
  const hasToolUse = message.content.some((b) => b.type === "tool_use");
  if (hasToolUse && message.stop_reason !== "tool_use" && message.stop_reason !== "pause_turn") {
    throw new Error(`tool input cut off by ${message.stop_reason}`);
  }
}
```

The `hasToolUse` condition is deliberate. A text answer that gets cut off is simply returned, whereas a cut-off turn holding a tool call has to be stopped before anything executes. `pause_turn` is allowed through, and from 0.121.0 the runner resumes such turns itself. The full loop also stops on `refusal` and `schema_enforcement_failed`.